Mei is testing her MCP (Model Context Protocol) client against a database tool and wants to know what a correct request looks like on the wire. Her draft moves the region out of the JSON and into a header.

The value is mirrored, not moved. SEP-2243 (created 2026-02-04, status Final) shows this for Streamable HTTP with `execute_sql`, a Google Cloud Spanner tool whose `inputSchema` declares `region` as a string with `"x-mcp-header": "Region"`. That annotation tells the client to add a header:

```http
POST /mcp HTTP/1.1
Content-Type: application/json
Mcp-Session-Id: 1f3a4b5c-6d7e-8f9a-0b1c-2d3e4f5a6b7c
Mcp-Method: tools/call
Mcp-Name: execute_sql
Mcp-Param-Region: us-west1

{
  "jsonrpc": "2.0",
  "id": 1,
  "method": "tools/call",
  "params": {
    "name": "execute_sql",
    "arguments": {
      "region": "us-west1",
      "query": "SELECT * FROM users"
    }
  }
}
```

`region` stays in `arguments`, while `query` has no annotation and gets no header. Mei restores the argument in the body and checks the current MCP specification, since the proposal omits later changes.